`Listsessionusers` is the operation ID of the Zoom Cobrowse SDK API endpoint that lists the users of a session. The Cobrowse SDK API reference in the partner-built Zoom plugin, part of Anthropic's knowledge-work-plugins repository, places it under the Sessions tag with the summary "List session users." Its method is GET, and its path appends `/users` to the path of a single session:

```
GET /cobrowsesdk/sessions/{sessionId}/users
```